The `resource_details` object names the content viewed in an `anthropic_access` event, which Access Transparency writes to the Compliance API Activity Feed when Anthropic personnel access covered content.

```json
"resource_details": { "type": "message", "id": "msg_1234ABCD" }
```

Its `type` enum currently has one value, `message`, and is extensible for future resource types. The `id` is a string or null. The `parent` identifier is `null` or omitted until resources with parents are supported, and it is omitted above.